**Q: I thought Claude's weekly plan only comes out as a Word doc. I live in Notion and Slack, so a file isn't much use to me.**

A Word document is just one option. Claude can also save your weekly plan as a spreadsheet, add it to your Notion workspace, or send it to you as a Slack message. A file is handy for reference, but if you want the plan in the tools you use every day, enable the connectors for those tools in Claude and then ask it to put the output there. With the Notion connector enabled, for example, you could say, "Add this week's plan to my Notion workspace."